A Claude Managed Agents resource that has turned read-only, with no call available to reverse the change, may have been archived. That is the lasting effect on agents, environments, sessions, vaults and credentials, while memory stores stop accepting writes. Teardown scripts should therefore leave sessions, and production agents, environments, vaults and memory stores, as they are unless the user has explicitly requested an archive or a deletion. The method to keep out of routine cleanup is `.archive()`, which is permanent.